An announcement in Slack should not bury its point: the most important information goes first, and the first line is clear, descriptive and able to serve as a headline. When there is something for readers to do, a clear call to action or next step comes last. Claude is given this structure among the Slack formatting best practices listed in `draft-announcement`, a command of the partner-built Slack plugin in anthropics/knowledge-work-plugins.